**Will a JSON schema force Claude's thinking into JSON too?**

*I'm new to this. I want Claude Opus 5 to think before it answers, and I also want structured outputs. I'm worried that the reasoning has to squeeze into my schema.*

It doesn't have to. With structured outputs on Claude Opus 5, the Claude API turns your schema into a grammar, the set of rules that constrains what Claude can write. The state of that grammar resets between sections of the response, so the thinking stays free of the schema. You don't need to reshape your schema to accommodate the thinking. This is how it works on Claude Mythos Preview and on each model whose version number is 5.5 or lower.